How far a credential can bill depends on which one the back end uses. Imagine that three customers have linked their Claude organizations to a developer's app. Requests sent with one customer's own OAuth access token can charge that customer only, never the other two. The token works because it counts as the app's operator service account, the non-human account in the developer's Claude organization that alone may bill linked customers. These are the two billing credentials of Linked billing, a beta feature on the Claude API.